Did you give your Docker Compose stack for self-hosted Claude Managed Agents its own project name? Then the terminal that you use for commands such as `docker compose down` and `docker compose up --build -d` needs that name set before you begin a rollback or change the idle limit. Export the name there as the environment variable `COMPOSE_PROJECT_NAME`.